Hoping to get enormous logs in front of Claude, a data engineer put 500,000 into Claude Code's `bashOutputMaxChars` setting. He also still exports `BASH_MAX_OUTPUT_LENGTH` from his shell profile, and he cannot tell which number counts.

Neither does as written. `bashOutputMaxChars` (Claude Code v2.1.261 or later) sets how many characters of a successful Bash or PowerShell command's output Claude receives inline. It takes a positive integer, and Claude Code clamps it into the range `4000` to `128000`, so his 500,000 acts as `128000`. As soon as the key is set, Claude Code ignores `BASH_MAX_OUTPUT_LENGTH`. With the key unset, the inline amount is up to 30,000 characters.

The highest effective value is:

```json
{
  "bashOutputMaxChars": 128000
}
```

Output beyond the limit goes to a file, and Claude gets a short preview plus the path.